**Q: Why can't the meeting prep look up "the Harringtons" at the custodian directly?**

A custodian knows accounts and their owners, but it doesn't know households. The `/pre-meeting` skill in Anthropic's Claude for Financial Advisors plugin therefore tells Claude to find the household's accounts first, following the plugin's rule file `partials/rules/account-only-systems.md`. The custodian read then goes out with the accounts the advisor confirmed. With a custodian such as Schwab, the order is account identification, advisor confirmation, and then the data pull for those accounts.